Tomás, a help desk technician, takes screenshots of group settings every Friday so that he can tell what changed when someone reports that a group is no longer visible to them. The Compliance API activity feed in the Claude API already holds a before-and-after record. When the visibility policy of an RBAC (role-based access control) group is updated, the feed records a `group_visibility_updated` activity.

```
GET /v1/compliance/activities?activity_types[]=group_visibility_updated
```

The activity's `group_id` is the tagged ID of the affected group. `policies` is an array describing the visibility policy after the update, and `previous_policies` is an array describing the policy before it. Comparing the two shows what changed. Both arrays are optional, so any script Tomás writes has to handle an activity in which one of them is missing.